Attaching a large image in Claude Code usually needs no preparation, because Claude Code shrinks it automatically to fit within the API limits before sending. When decoding or downscaling doesn't work, Claude Code shows a message that starts with `Unable to resize image`. Read the limit from the message itself, since the number differs between cases: `2000x2000px` and `2576x2576px` are both values that can appear. One form looks like this:

```text
Unable to resize image — could not verify image dimensions are within the 2000x2000px API limit.
```